Kwame maintains an internal tool whose calls to Claude on Google Vertex AI have to run as another service account, not as the identity that launched the tool. He has already built a Google credential object for this in a TypeScript variable named `authClient`, and he needs the Claude client to use it.

The Anthropic SDK for Google Vertex (`@anthropic-ai/vertex-sdk`) handles this with the `authClient` option. For advanced use cases such as service account impersonation, which means acting as a different service account, the `AnthropicVertex` client accepts a pre-configured `AuthClient`, an authentication client set up in advance:

```js
import { AnthropicVertex } from '@anthropic-ai/vertex-sdk';

const client = new AnthropicVertex({
  authClient,
  region: 'global',
  projectId: 'my-project-id',
});
```

One object that fits this option is an `Impersonated` credential from `google-auth-library`. Kwame passes his existing object and fills in his own project ID.